Developers who use Claude Code, Cursor, Windsurf, GitHub Copilot or Codex can connect those tools over MCP, the Model Context Protocol, to a plugin that supplies context from their team's code, conversations, issues and docs. That plugin is Unblocked, listed on the Claude marketplace. As an alternative to MCP, its listing offers access by way of Unblocked's own CLI and API.